**Two things to settle before connecting**

The owner of a small towing business hears that his operations manager wants to ask Claude about the trucks. He has two questions: does someone need to switch this on, and could it affect what the company pays for?

The listing for the Samsara MCP plugin, which connects Claude to a Samsara account, speaks to both. First, an administrator in the user's organization must enable MCP access. Second, usage may count toward the organization's Samsara plan and AI credits. The listing's wording is "may count," so it states a possibility and not a certainty.

In practice, the operations manager needs an administrator to enable MCP access before she can use the plugin. The owner should keep in mind that her usage may count toward the company's Samsara plan and AI credits.